**Q: After the inbox-manager digest asks whether to send or review, what happens with each answer?**

The inbox-manager skill in Anthropic's Small Business plugin gives Claude an instruction for each case. The question is the approval prompt that closes the email digest, for example "Send all 11 drafts, or review them one at a time?"

If the owner says "send all," the skill tells Claude to send all of the drafts and then report what went out. If the owner chooses to review, Claude is to show the drafts one at a time, with the original email above each draft. Putting the original on top lets the owner see what is being answered while reading the reply.